Omar has just finished a first call with a new client and wants to know what details to have ready before he sets the engagement up.

In the regulatory-legal plugin from Anthropic's claude-for-legal repository, `/regulatory-legal:matter-workspace new` runs an intake interview that collects seven items:

1. The client, meaning the party represented, or the internal business unit if in-house.
2. The counterparty, of which there may be multiple.
3. The matter type.
4. The confidentiality level.
5. Key facts in 2–5 sentences, covering what the matter is about, who the stakeholders are and what is at stake.
6. Matter-specific overrides to the practice playbook, such as "client requires 24-month LoL cap not 12".
7. The slugs, or short names, of related matters.

The skill then writes `matter.md` for the new matter.